**Q: Has anyone outside Matillion vouched for the quality of what Maia builds? Speed is nice, but I care whether the logic holds up.**

Ammad Baig, Director of Enterprise Data & AI Services at Precision Medicine Group, addressed both points in Anthropic's Matillion case study. Speaking about Maia, Matillion's Claude-powered AI assistant, he said: "Maia handles everything from legacy ETL migrations to building production-ready pipelines at machine speed, with logic quality we can trust." He also described the effect on his team: "It's fundamentally accelerating our workflow while reducing manual overhead." His comments cover migrations of older ETL processes as well as new pipelines, and they reflect his own team's experience with Maia.